**Advisor tool (beta): valid advisors for Claude Fable 5.2 and Claude Mythos 5.2**

The advisor tool, in beta on the Claude API, pairs an executor (the model running the request) with an advisor model that must be at least as capable. A Claude Fable 5.2 or Claude Mythos 5.2 executor accepts only `claude-fable-5-2` or `claude-mythos-5-2` as the advisor's `model`. A Claude Fable 5.1 or Claude Mythos 5.1 advisor returns a 400 error. This is the field to set inside the advisor tool definition, shown as a JSON fragment:

```json
"model": "claude-fable-5-2"
```